Morningstar and PitchBook bring "decades of independent, analyst-backed intelligence to Claude," according to a partner statement on Anthropic's Claude for financial services page. The statement says that investors need AI they can trust and that trust starts with the data behind it. It describes the joint work as building the intelligence layer that powers smarter decisions across public and private markets.